**If a sandbox script writes results into nested folders, does the code execution tool on the Claude API hand all of them back to me?**

No. Capture is limited to one level of one directory. Every `bash_code_execution` call (the sub-tool that runs shell commands) receives its own new, empty directory, which the command sees as `$OUTPUT_DIR`. Once the command completes, the files sitting at the top level of that directory are captured, and each one shows up as a `file_id` entry in the result's `content` list.

A file at `$OUTPUT_DIR/plot.png` is returned. One at `$OUTPUT_DIR/charts/plot.png` is below the top level, so it isn't, and neither is one at `/tmp/plot.png`. Files written outside the top level of `$OUTPUT_DIR` remain in the container. Since each call starts with an empty directory, the files must be placed there by the command whose result should carry them.